Before launching any AI pilots, a life sciences organization needs an honest view of where it stands. One way to get it is to rate each area of readiness on a scale where 1–2 means Building foundation, 3–4 means Growing capability and 5–6 means Transformation ready. That three-level scoring belongs to the Life Sciences AI Adoption Index, the self-assessment tool that Anthropic provides in its Enterprise AI Transformation Guide for Life Sciences.